**Does it matter what the agent is in the middle of when I interrupt it? I'd assumed the stop is always instant.**

It matters. A `user.interrupt` event in Claude Managed Agents (beta) takes hold at different speeds depending on the agent's current activity. If a model response is in progress, that response stops immediately. If tool calls are running, the interrupt can take longer to apply.

An interrupt sent while the agent is writing out an answer therefore cuts the text off right away, while one sent during a test run executed through a tool may lag. During that delay the session stays `running` and the interrupt's `processed_at` stays `null`. Once the agent applies the interrupt, the `user.interrupt` event appears on the session's event stream.